`traces.max_content_bytes` is an int32 setting on a Claude API telemetry destination, the beta resource for exporting an organization's OpenTelemetry spans. It gives the largest number of content bytes allowed in a single exported span. Content longer than that is shortened by the API to this size ahead of delivery. A value of `null` sets no bound of the destination's own, leaving only the API's maximum. The limit takes effect only when `traces.content_mode` is `content`.